**Choosing between Workspace Developer and Workspace Limited Developer for our junior engineers on Claude Platform. Does "Limited" mean they can't build anything?**

They can still build. A Workspace Limited Developer creates and manages API keys and uses the API, just as a Workspace Developer does. The differences show up only in the Claude Console interface, where the limited role cannot:

- download or delete files on the Files page
- open or start Claude Managed Agents sessions
- open Managed Agents memory stores
- manage Managed Agents deployments

None of these limits apply to the API, and they aren't a security control. Pick the role knowing that it narrows what your engineers can do in the Console and leaves their API access unchanged.